**Changing, reading, and removing a registered receiver**

When your receiver for Anthropic's organization events moves to a new address, you can edit the existing endpoint. Five fields are editable: `url`, `name`, `description`, `enabled_events`, and `state`. The edit is a `POST` to `/v1/organizations/webhooks/{webhook_endpoint_id}` in the Admin API, and that same path answers `GET` to read one endpoint and `DELETE` to remove it. Without the ID, `/v1/organizations/webhooks` takes `POST` to register a new endpoint and `GET` to list them. These requests manage organization webhooks, a Claude API beta feature.